# Troubleshooting: a Claude Code cloud session cannot clone a GitHub Enterprise Server repository

**Applies to:** Claude Code cloud sessions, started with `claude --cloud` or from claude.ai/code, on repositories hosted on GitHub Enterprise Server (GHES), a self-managed GitHub instance. GHES support is available for Team and Enterprise plans.

## Symptom: "Authentication failed while accessing the repository"

*Possible cause:* your own GitHub Enterprise account has not been connected to Claude.

*Fix:* go to claude.ai/code, open the repository picker and choose the connect option for your GHES instance. After connecting, start a new session.

Owners have a second way to connect their GitHub Enterprise account:

1. Open **Organization settings > Git providers** and find the GitHub section.
2. Click the **Connect** or **Add organization** button.
3. Pick the GHES hostname from the **GitHub instance** dropdown.
4. Click **Connect**.

## Symptom: `claude --cloud` fails with a clone error

*Fix:* ask an Owner of your Claude organization to verify two things.

- **Setup and installation.** Admin setup, the one-time flow in which an Owner connects the GHES instance and creates a GitHub App on it, must be finished. That GitHub App must also be installed on the specific repository you are working in.
- **Hostname.** The hostname recorded in **Organization settings > Git providers** must match the one in your git remote. Claude Code detects the GHES host from the remote in your working directory, so a clone from `git@github.example.com:platform/api-service.git` needs a connection configured for `github.example.com`.